**Letting an agent reach Sentry over MCP while `bash` stays offline**

An agent can have no shell network at all and still call MCP tools. The Sentry triage quickstart for Claude Managed Agents does this under `networking.type: limited` with an empty list, `allowed_hosts: []`, which leaves shell commands nothing to reach and makes the MCP tools the sole route to Sentry. The platform's connection to declared MCP servers needs its own opt-in, and `mcp_egress_blocked_error` is the failure a session hits when it is missing. That opt-in is `allow_mcp_servers: true`.